Agent names in Claude Code can be reused, for example by a background agent that is spawned again, so a message sent by name could end up with a different agent than before. Claude Code blocks that delivery and returns an error identifying the name's current holder, which lets Claude pick the right target. This safeguard is a name check in the `SendMessage` tool. Its scope is the current conversation, and running `/clear` resets it.